The allowlist for Claude in Chrome, Claude's browser extension, names the sites that Claude is permitted to access. The blocklist names the sites that Claude should never access, regardless of other settings. Claude already has default blocked categories, and the blocklist adds an extra layer of protection beyond them. Owners on Team and Enterprise plans configure both lists for their organization.